Reminders integration in Claude on iOS lets Claude create new reminders and add items to existing lists in the iOS Reminders app. Claude requests Reminders access if it hasn't been granted. Reminders can be given due dates, priorities and notes, and recurring reminders can be managed for regular tasks. One limit applies: Claude cannot create or edit reminder lists themselves, only the items within lists that already exist.